The Sumo Logic plugin, listed in the Claude marketplace, connects Claude to a user's Sumo Logic environment. Once the two are connected, the user can ask Claude in natural language to query logs, investigate security insights, search alerts and manage operational dashboards. Its listing groups this work into four capability areas: Log Search, Cloud SIEM, Alerts and Dashboards.